A plain question such as "How do I configure the timeout settings?" is enough to get a cited answer from a supported model like claude-opus-5 through the Claude Messages API. The response's text blocks that rely on the supplied documents carry the citations, and the prompt needs no extra wording about attribution. Demanding JSON-only output changes this, and few citations or none might come back. The behavior depends on sending the documents as `search_result` blocks with citations turned on through `"citations": {"enabled": true}`.